"Cognitive multiplier" is the phrase Anthropic chose for what a development team gains as software building moves from being human-written to being human-guided. Anthropic presents that move as a fundamental shift in how software gets built. The practice it is describing is agentic coding, and the argument appears in the guide "Scaling agentic coding across your organization," whose insights are dated August 2025.